**Q: What does the Earnings Reviewer agent in Anthropic's financial-services repo actually do?**

It works through three stages in order. The Earnings Reviewer, whose slug is `earnings-reviewer`, takes an earnings call and the related filings as input, updates a financial model from them, and then drafts a note. Its README condenses the flow to one line: "Earnings call + filings → model update → note draft." The template lives in the `anthropics/financial-services` GitHub repository under `managed-agent-cookbooks/`, where it is listed with the equity-research vertical plugin. Being a managed-agent template, it is a deploy manifest for a Claude Managed Agent that a platform team runs behind its own workflow engine. The written output is described as a draft.